A youth soccer league secretary is ready to email a sign-up sheet that Claude made, and a parent on the committee asks whether families will need special software, or whether they will have to print and scan it.

An interactive PDF form created by Claude opens in any PDF reader. Parents click into a field to type, choose an entry from a dropdown, or check a box. Once they complete the form, their responses save with the PDF itself, and they can send that file back to the secretary. She can therefore distribute the PDF and tell families to fill it in on screen and return it. Before sending, she should download the file and try the fields herself, because the preview in chat shows only the visual design.